Turning on body substitution for a stored API key does not reset the header setting, and it does not interrupt the agent. In Claude Managed Agents (beta), an environment variable credential in a vault accepts an update naming only one of the booleans `header` and `body`, and the unnamed one keeps its value. Sessions in progress adopt the change as they would a rotated secret, with no restart, and apply it to subsequent outbound requests. The object being updated is `injection_location`.

```json
{"injection_location": {"body": true}}
```